The risk-appetite questions in the `cold-start-interview` skill of Anthropic's product-legal plugin (anthropics/claude-for-legal) feed two other skills, `/launch-review` and `/is-this-a-problem`. They set what counts at the company as a P0 blocker, an issue that stops a launch, versus an FYI. Claude asks where leadership sits on a "conservative / middle / aggressive" scale for product-launch risk and whether any category differs. It also asks whether the posture is "move fast and defend later" or "get it right before we ship," and whether that varies by product area.